A ribbon button labeled **Claude** in Excel, Word, or PowerPoint and an entry named **Claude for Government** in Office and the Microsoft 365 admin center belong to the same add-in. Claude can edit a user's open file there because the add-in's manifest requests Office's permission to read and change the open document. That manifest, an XML file, installs Claude for Microsoft 365, which is in early access in Claude for Government.